When a user chooses to import a Claude Desktop export into Claude Desktop on third-party (3P), an unzipped copy of that export is stored on the device. The copy is inside the application-data directory, which on Windows is `%LOCALAPPDATA%\Claude-3p\`. The folder to look in for the unpacked export is `import-bundles/`.